The Attio integration for Claude covers emails with three tools, and it covers calls and meetings with another three. Its email tools are `get-email-content`, `search-emails-by-metadata` and `semantic-search-emails`. Its call and meeting tools are `get-call-recording`, `search-call-recordings-by-metadata` and `search-meetings`. The Claude marketplace listing for Attio, a CRM (customer relationship management system), includes all six.